A wedding planner named Greta relies on a vendor tracker that Claude built for her as an artifact, an interactive page that opens beside the conversation. She wants to try reorganizing everything around a timeline, but she worries the new layout will be worse. Her fallback so far has been taking screenshots of the current version.

Claude has a better safeguard: Duplicate. Before a big change to an artifact, Greta opens the artifact's title menu and chooses Duplicate. She then has two artifacts, so she can compare the two or go back.

With the duplicate made, she asks Claude in the conversation for the overhaul, for example "Reorganize the vendors along a timeline." If the timeline turns out harder to use than the old layout, the unchanged version is still there for her.